**Q: I assumed Genspark picked Claude for coding strength, the way Replit did. Was that the reason?**

A: No. Anthropic's Problem Solvers page gives coding capabilities as Replit's reason, but says that Kay Zhu, co-founder and CTO of the AI workspace Genspark, chose Claude for its reasoning capabilities. Zhu explains the contrast he saw, without naming a model version: "With every other model, we had to predefine every step. Anthropic's model changed everything about how we build." Anthropic adds that he found something beyond the model, a close partnership that let him take Genspark further than he could alone.